**Self-hosted Claude Managed Agents on Docker Compose: the three components**

Self-hosted Claude Managed Agents comes with a Docker Compose stack that fits on a single machine. The stack has three components: the server, the PostgreSQL database that belongs to the server, and a set of workers. The workers run sessions, and every session gets a sandbox container of its own. This Compose setup is intended for development rather than production.